**Trying to bill cloud work to an API key**

A startup founder uses Claude Code cloud sessions to clear small bugs while she is in meetings. She wants that work charged to the company's Claude Console key, so she adds `ANTHROPIC_API_KEY` to the cloud environment. The sessions keep running on her subscription. She tries `ANTHROPIC_AUTH_TOKEN` next, with no change.

Her setup isn't faulty. Claude Code cloud sessions always use the user's subscription credentials, and setting `ANTHROPIC_API_KEY` or `ANTHROPIC_AUTH_TOKEN` in the cloud environment doesn't override them.

Those two variables apply to the Claude Code CLI and the surfaces that wrap it, including the VS Code extension, the Agent SDK, and GitHub Actions. For work that must run on the Console key, she uses one of those surfaces with `ANTHROPIC_API_KEY` set, approving the key when an interactive session asks. Her cloud sessions stay on the subscription.